Google Maps, the service behind Claude's maps and weather content, receives two pieces of user information besides the search request. The first is the user's IP address. The second is location data, which Google gets only if that user has consented. Both are shared so that Google can return relevant results, and both are subject to Google's privacy policy.